**Bad credential or wrong caller: debugging refused link checks and unlinks**

When Linked billing (Claude Platform OAuth, a Beta Service) refuses a status check or an unlink on authentication grounds, ask two questions. Was a valid credential sent, from a federation rule that includes `workspace:developer`? If not, `GET /v1/user_profiles/{id}` and `POST /v1/user_profiles/{id}/unlink` each respond with `401`. Does the caller act as the operator service account of the very app whose client ID is in `oauth_app_id`? A different account, such as another app's, is turned away by both calls with `403`.